Half-written scheduler code sits in the repository of a warehouse-layout planner: rules for which helper gets which job, a cap on parallel jobs, and a filter for trivial requests. The developer assumed the application had to enforce all of it.

A multiagent session in Claude Managed Agents (beta) needs no orchestration code. The coordinator receives delegation tools automatically and decides when to use them, guided by its `system` prompt. That prompt should cover what to hand off and to whom, how many to run at once, what to keep, and what is too small to delegate. For example:

```python
system=(
    "Send each zone's pick-history file to a Slotting analyst, four at once. "
    "Send aisle-width checks to Clearance checker. "
    "Keep the final layout and summary for yourself. "
    "Move single shelves yourself; that is too small to delegate."
)
```

Subagents see none of the coordinator's conversation, so the prompt should also require paths, constraints and a report format in each task.